**Choosing a side effect when stopping plugin updates**

An administrator who wants Claude Code to stop updating plugins in local Code sessions of Claude Desktop on third-party (3P) can pick a key by the extra effect that suits the organization. If halting Claude Desktop's own updates is acceptable, the key is `disableAutoUpdates` with the value `true`. Giving up product analytics and Claude Code's other nonessential requests to Anthropic points to `disableNonessentialTelemetry` as `true`. Hiding unprovisioned marketplaces and no longer loading their plugins comes with `userPluginMarketplacesEnabled` as `false`. At least one of these is already part of both the Restricted profile and the Locked down profile.